**Persistent transcripts, ZDR and HIPAA when agents use `wag` credentials**

A Claude Managed Agents session keeps state, and its transcript stays until it is deleted. Zero data retention (ZDR) therefore isn't available, apart from self-hosted Managed Agents covered by Legacy ZDR. HIPAA ineligibility extends to every Managed Agents sub-feature. Both statuses hold when an agent authenticates to an MCP server with a `wag` credential, the vault credential type behind workload authorization grants (beta).